**Q: I just installed the legal-clinic plugin from anthropics/claude-for-legal. I assume `/legal-clinic:customize` can build my clinic profile from scratch, right?**

That's mistaken: customize only adjusts a profile that already exists. The skill begins by reading the clinic profile from this file:

```
~/.claude/plugins/config/claude-for-legal/legal-clinic/CLAUDE.md
```

If that config does not exist, or if it still contains `[PLACEHOLDER]` values, the skill tells Claude to send you to the setup interview with this message: "You haven't run setup yet. Run `/legal-clinic:cold-start-interview` first — customize is for adjusting a profile you already have." On a fresh install, run the cold-start interview and come back to customize when a value needs changing.